**I just did my whole commission reconciliation with Claude in the chat. If I ask it to turn that into a skill, will it make me explain everything again?**

It shouldn't. The build-agent skill in Anthropic's Small Business plugin (GitHub repository anthropics/knowledge-work-plugins) turns a task that an owner keeps doing by hand into a named, reusable skill. Its instructions tell Claude: "Do not re-interview about a task they just walked through." The stated reason is that the transcript is the spec, meaning the conversation you just had is the specification for the new skill. Claude is told to extract the workflow from that transcript, and the skill treats the corrections you made along the way as the most valuable part.